**Is there some "from the beginning" mode on the Claude Managed Agents event stream, like rewinding a message queue?**

No. The Managed Agents SSE stream (`GET /v1/sessions/{id}/events/stream`) is live-only. It starts at the moment you connect, and it replays neither earlier events nor the session's current state.

History lives behind a separate endpoint, `GET /v1/sessions/{id}/events`, which is a paginated list of the session's events. Use the list for the past and the stream for everything from connection onward. If you need both, open the stream first, fetch the list second, and dedupe by event ID. In Python:

```python
stream = client.beta.sessions.events.stream(session_id=session_id)
history = client.beta.sessions.events.list(session_id=session_id)
```